**Letting Claude drive the setup of the Managed Agents MCP server**

Setup of the TypeScript MCP server for Claude Managed Agents can be left largely to Claude. In a checkout of anthropics/claude-quickstarts, move into the folder with `cd managed-agents/mcp-server-typescript`, install dependencies with `bun install`, and then run:

```bash
claude "walk me through setting this up"
```

Claude's opening question is which client the server is for, and it then takes the matching route. Its instructions come from a file in the quickstart covering the mental model, setup for both clients, gotchas and debugging, called `skill.md`.